**Q: We'd like to add virtual backgrounds to our Zoom account from a script, and later clear some out again. I've never touched the Zoom API. Which calls handle that?**

Both jobs use a single path in the Zoom Accounts API, and the HTTP method decides which one happens. The Accounts reference in the Zoom plugin for Claude lists them this way:

```
POST   /accounts/{accountId}/settings/virtual_backgrounds
DELETE /accounts/{accountId}/settings/virtual_backgrounds
```

`POST` uploads virtual background files, and its operation ID is `uploadVB`. `DELETE` deletes virtual background files, and its operation ID is `delVB`. Replace `{accountId}` with the account's ID. Because Zoom defines scopes per operation, the reference advises checking each operation's Zoom API Hub page for the exact scopes before implementation.